**I assumed that omitting extended thinking output would break follow-up turns in a conversation with Claude. Doesn't it wipe out the thinking blocks?**

The blocks survive, and only their text is removed. When `thinking.display: "omitted"` was introduced for extended thinking on March 16, 2026, Claude API responses using it still contained thinking blocks. Each one had an empty `thinking` field, which is where the reasoning text would otherwise appear, while its `signature` was kept. That preserved `signature` is what maintained multi-turn continuity, so the setting was designed to work in ongoing conversations. The gain from leaving the thinking content out was faster streaming, and billing did not change.